Three timestamps written like `"2019-12-27T18:11:19.117Z"` appear in Anthropic's sample JSON for a Claude Managed Agents memory store (a workspace-scoped container for agent memories): `archived_at`, `created_at` and `updated_at`. Beside them sit `id`, `name`, `description`, a `metadata` object whose values are strings (shown as `{"foo": "string"}`), and `type` with the value `"memory_store"`. This set of fields is the example 200 response of the Claude API's beta Retrieve a Memory Store endpoint, `GET /v1/memory_stores/{memory_store_id}`.